A security engineer has just added three Microsoft Purview labels to the `sensitivityLabels` block list of Claude Desktop's local Microsoft 365 connector, and he wants proof that it works before announcing it.

First, the list has to be live. In Claude Desktop 20.24353.0 or later, it takes effect at the app's next check of the configuration, with no restart. Earlier versions apply it when Claude Desktop restarts.

Then, on one device, he asks Claude to read two files: one carrying a listed label and one without. A working list means the first read fails and the second succeeds.

The connector's log gives a second confirmation. In Claude Desktop's logs directory on that device, `mcp-server-office365-builtin.log` contains a line with `"event":"local_label_policy_loaded"`. Its `"labelCount"` value is the number of labels listed, which should be three in his case.